**Nesting question: for hand-split chunks sent to the Claude API, does the citations switch go on each chunk, inside `source`, or somewhere else?**

It goes on the `document` block itself. In a custom content document, where you supply your own text blocks as chunks, `title`, `context` and `citations` are top-level keys that sit beside `source`. In Python the block looks like this:

```python
{
    "type": "document",
    "source": {
        "type": "content",
        "content": [{"type": "text", "text": "First chunk"}],
    },
    "title": "Document Title",
    "context": "Context about the document that will not be cited from",
    "citations": {"enabled": True},
}
```

Text in `context` describes the document and is not cited from. Anything you want Claude to be able to cite belongs in a text block under `source.content`.